Priya maintains an older Model Context Protocol (MCP) server for a bookshop. The server borrows the client's language model, runs a stock lookup when the model asks for one, and sends the answer back. She wants to attach a cover photo and a short note to that answer.

The feature she is using is MCP sampling, in which a server requests a model generation through the client, and it does not allow this. Once a user message holds a block of `type: "tool_result"`, the message MUST hold only tool results. Text, image and audio blocks cannot sit beside them, so Priya leaves the photo and note out of that message's top-level content.

Sampling is deprecated as of protocol version 2026-07-28. New implementations SHOULD NOT adopt it, and existing ones like Priya's SHOULD migrate to integrating directly with LLM provider APIs.